An MCPB bundle, a local MCP server packaged with its runtime, is run by its host in three steps: the host reads `manifest.json`, launches `server.mcp_config.command` as a stdio MCP server, and pipes messages to it. The build-mcpb skill in Anthropic's mcp-server-dev plugin points out that, from the code's perspective, this is identical to a local stdio server. The tool logic contains nothing specific to MCPB, and packaging is the only difference.

```json
"mcp_config": {
  "command": "node",
  "args": ["${__dirname}/server/index.js"]
}
```